# Pre-launch checklist for a new organization webhook endpoint

Organization webhooks are a beta feature of the Claude API (beta header `webhooks-2026-10-07`), managed with the Admin API under `/v1/organizations/webhooks`. An endpoint is the URL where Anthropic sends events about the organization.

**Before the create request**

- [ ] The `url` is HTTPS on port 443.
- [ ] Its host is a public domain name and not an IP address.
- [ ] No other enabled organization webhook endpoint in the organization already uses this URL.
- [ ] `enabled_events`, an array of strings, lists at least one event type, such as `external_storage.failed`.
- [ ] `name` and `description` are filled in if a label would help the team. Both are optional strings.

**When the response arrives**

- [ ] The `signing_secret`, which starts with `whsec_`, is written to secure storage right away. Apart from this response, only a response that replaces the secret includes it.
- [ ] The `id`, which starts with `wep_`, is recorded. Anthropic sets it, along with `created_at` for the creation time and `updated_at` for the latest change.
- [ ] Code that parses the object treats `id`, `url`, `name`, `description`, `state`, `disabled_reason`, `created_at`, `updated_at` and `signing_secret` as strings.

**Before depending on the endpoint**

- [ ] The team knows whether the default workspace's encryption key encrypts the endpoint's name, description or signing secret. If it does and that key fails, every event might be missed until the key works again.
- [ ] If the endpoint receives customer-owned storage events, a scheduled job reads each checked bucket's `status.healthy`, the result of Anthropic's daily check. That field stays up to date during such a key failure.